Anthropic's model deprecation and retirement schedule covers four platforms: the Claude API, Claude Platform on AWS, Claude Models on Google Cloud (Anthropic managed) and Microsoft Foundry. A model's deprecated or retired status and its dates hold on those four. Amazon Bedrock and Claude Models on Google Cloud (Google managed) set schedules of their own.